Four habits structure how a student learns with AI in the AI Fluency for Students course on Claude Academy: staying aware of what they are trying to learn, directing the AI to coach them, checking honestly that they are learning, and following academic policies while standing behind their work. In that order, the habits are named Delegation, Description, Discernment and Diligence, and the course refers to the set as the 4Ds.